**Decision guide: which GitHub token does a Managed Agents session need?**

When a Claude Managed Agents session (beta) mounts a repository as a `github_repository` resource, the `authorization_token` field is optional. Java and PHP call it `authorizationToken`; C# and Go call it `AuthorizationToken`. The token serves two purposes, cloning and pushing, and it is left out of API responses. Choose according to what the agent must do.

- **Read a public repository and experiment locally.** No token is needed. The clone succeeds, and the agent can even make commits inside its copy. Those commits cannot be pushed, because `git push` fails without a token.
- **Push to a public repository.** Supply a token.
- **Work with a private repository at all.** Supply a token with the `repo` scope. If you leave it out, the session is still created, and the failure shows up later when the clone is attempted.
- **Create pull requests.** The required scope is `repo`.
- **Read or create issues.** Use `repo` for a private repository, or `public_repo` otherwise.

Whichever case applies, grant only what the task requires. Fine-grained personal access tokens limited to the minimum permissions are the recommended choice, and tokens with wide access to your GitHub account should be avoided.

Mounting is one of two GitHub routes in Managed Agents. The mount puts the code in the sandbox, and a connection to the GitHub MCP server, declared on the agent, is what the agent uses to make pull requests.